**Q: I'm new to this. I assumed the Bajaj Finance connector in the Claude marketplace only shows loan information, and nothing about the EMI Card or Bajaj's products in general. True?**

No, it covers more than loans. The Bajaj Finance connector shows your EMI Network Card limit, its status and the card details, so a question like "How much limit is left on my EMI Card?" is within its scope. It also answers questions about Bajaj Finance products, charges and eligibility. Its tool list includes `emi_card_details` and `show_emi_card`, along with `product_info`, `product_faq`, `product_constraints` and `product_master_list`. Asking about eligibility does not start an application, because the connector is read-only and never submits applications on your behalf.